Someone browsing the Claude marketplace for a data and AI observability integration will find one under the name Monte Carlo. Its entry sits at claude.com/marketplace/plugins/monte-carlo with the short description "Data & AI observability". From that page, the "Add to Claude" link, which opens in a new tab, is the way to bring Monte Carlo into Claude.